**Running setup when a second repo joins the session**

*New to Claude Code hooks here. Halfway through a session I often pull in another repository, and then I have to install its dependencies by hand. Is there a way to automate that?*

Yes, with the DirectoryAdded event. Hooks are handlers, such as shell commands, that Claude Code runs automatically at set points in its lifecycle. DirectoryAdded runs after you add a working directory mid-session using the `/add-dir` command, and also after an SDK client adds one through the `register_repo_root` control request. Preparing a freshly added repository, for instance by installing its dependencies, is what it is for.

Be aware that the `--add-dir` startup flag doesn't trigger it, since SessionStart covers those directories. The hook also runs in the background, without Claude Code waiting for it.